A Kubernetes TokenReview is how `cma-dispatcher` (anthropics/anthropic-cli) authenticates `GET /work-item` on the claim path (`sandbox_claim`), where each CMA session gets its Sandbox through a SandboxClaim. The dispatcher verifies the request's bearer token for audience `cma-dispatcher`. Three things must hold: the token verifies for that audience, it belongs to `system:serviceaccount:<namespace>:<sandbox service account>`, and it carries `authentication.kubernetes.io/pod-uid`.